Testing each token-spending level against your own evals again is the recommended step when a Claude Sonnet 5 workload starts running on Claude Sonnet 5.5. The reason is calibration: the same level name produces a different amount of thinking on the newer model, so the old choice should not be carried over. The sweep can cover `low`, `medium`, `high`, `xhigh` and `max`, all of which Claude Sonnet 5.5 supports. These are values of the effort parameter (`output_config.effort` in the Messages API), which falls back to `high` on the Claude API when omitted.